**Corrupt or invalid: two ways a plugin's manifest can fail**

Two add-ons that Diego built for his game studio refuse to install in Claude Code, with similar complaints, and he wants to know whether they share one bug.

Both are plugins, and in both cases Claude Code fetched the plugin and then failed to read its manifest, the file `.claude-plugin/plugin.json`. The wording says which check failed:

* `Plugin <name> has a corrupt manifest file`, followed by `JSON parse error:`, means the file isn't valid JSON.
* `has an invalid manifest file`, followed by `Validation errors:`, means the file parses but fails the schema. A missing required field, for example, shows up as `name: Invalid input`.

Diego's first plugin says `corrupt`, so he looks for broken JSON syntax. His second says `invalid`, so the JSON parses and he checks the fields listed. Neither plugin can be installed until its file is fixed.